# Server-side fallback is unavailable for batched requests

Server-side fallback, configured with the `fallbacks` parameter of Claude's Messages API, does not apply to the Message Batches API. A batched request that contains `fallbacks` gets a validation error. The consequence for refusals is that the server performs no fallback for a refused request in a batch, and the developer has to retry that request instead.